**Fetching only recently changed Claude Academy enrollments**

To retrieve just the Claude Academy enrollments that changed within a time window, send RFC 3339 timestamps as bounds and sort with `order_by=updated_at`. A lower bound goes in `updated_at[gt]` or `updated_at[gte]`, an upper bound in `updated_at[lt]` or `updated_at[lte]`, and one request may combine them. Lower bounds are not exact: enrollments updated slightly earlier than the timestamp come back too. These filters are part of the Claude API's List Academy Enrollments endpoint, which takes an Admin API key scoped `read:academy` and serves only Claude Enterprise organizations without HIPAA readiness.

```
GET /v1/organizations/academy/enrollments?order_by=updated_at&updated_at[gt]=2026-12-08T18:04:10Z
```